Twenty people are following a public discussion about a delayed product release, and a junior product manager wants AI help with her reply. Her worry is that an unpolished answer will appear in front of everyone before she has read it. Claude in Slack, which Anthropic launched on October 1, 2025 as a way to use Claude inside a Slack workspace, handles public threads with a private step. When a user asks Claude to help in a public thread, Claude drafts its response privately first. The product manager can review the draft, edit the wording, or regenerate it for a different version, all before sharing it with the team. Anthropic describes this as keeping the user in control throughout the process.